# What a Compliance API delete leaves behind

Claude Enterprise organizations can permanently delete claude.ai chats, files and projects through the Compliance API, using a Compliance Access Key with the `delete:compliance_user_data` scope. Every successful delete is irreversible, but related content can outlive it. What remains depends on which resource was deleted.

**After a chat is deleted.** In the unified Claude experience, almost all files that Claude gave the user go with the chat. Two exceptions apply. A file can stay when another chat or project in the organization uses it, and files that Claude gave before October 8, 2026, can remain however the chat was deleted. Code artifacts also survive, both those Claude created in the chat and those a user created by sharing content from it. They have their own endpoint, Delete code artifact.

**After a file is deleted.** Delete file does not reach two kinds of copy. The first is a copy held in a chat's session in the cloud. Deleting the chat removes the sessions started for it, although sessions that those sessions started are untouched. The second is the copy that a chat keeps for running code when the file was uploaded with code execution on. That copy goes away only when each chat that uses the file is deleted.

**After a classic project is deleted.** A classic project is the kind that bundles chats. Delete project leaves its Cowork scheduled tasks in place, and the Compliance API has no endpoint for deleting them. The user who owns a task can remove it in claude.ai.